A freelance developer is writing her first script to schedule weekly calls for a tutoring business, and she is unsure what address every request should start with. The `build-zoom-rest-api-app` skill, part of the partner-built Zoom plugin in the GitHub repository anthropics/knowledge-work-plugins, gives the answer: the base URL of the Zoom REST API is `https://api.zoom.us/v2`. The same address appears as "Global (default)" in the skill's table of regional URLs, so it is the one to use when no region has been chosen.

Endpoint paths are appended to that base. Listing active users, 300 to a page, looks like this:

```bash
curl "https://api.zoom.us/v2/users?page_size=300&status=active" \
  -H "Authorization: Bearer ACCESS_TOKEN"
```

Creating a meeting follows the same pattern, with a POST to `https://api.zoom.us/v2/users/HOST_USER_ID/meetings`.